**Q: My Python notebook created custom skills on the Claude API without trouble yesterday. Today I ran the same cells again and the upload fails. Nothing in the folder changed. What could cause that?**

A name conflict is a likely cause. Custom skills cannot have duplicate display titles, according to the Claude Cookbook custom Skills tutorial published October 15, 2025. The display title is the human-readable name that you pass as `display_name` in the Anthropic Python SDK:

```python
skill = client.skills.create(
    display_name="My Skill",
    files=files_from_dir("path/to/skill")
)
```

If the skill from yesterday's session still exists in your workspace, running this call again tries to create a second skill with the same title, and the two conflict. Call `client.skills.list(source="custom")` to see what is left over. You can then delete the old skill (which also deletes all its versions), pick a different title, or update the existing skill with a new version.